# CSV File or Data Warehouse: Two Zoom Export Examples Compared

Of the three export patterns in the Usage Reporting & Analytics guide of the Zoom plugin for Claude, two define an output format: a CSV file for business intelligence tools and JSON records for a data warehouse. The third pattern, a scheduled daily job, calls the warehouse export. The plugin lives at `partner-built/zoom-plugin` in `anthropics/knowledge-work-plugins`.

| | CSV export | Warehouse export |
|---|---|---|
| Function | `exportMeetingsToCSV(fromDate, toDate, outputPath)` | `exportToDataWarehouse(fromDate, toDate)` |
| Treatment of fields | Selects nine | Keeps all and adds two |
| Tool used | `json2csv` | `bigquery` client |
| Destination | File at `outputPath` | Table `meetings` in dataset `zoom` |

The CSV version narrows each meeting to `id`, `uuid`, `topic`, `start_time`, `end_time`, `duration_minutes`, `participants_count`, `host_email` and `has_recording`. It takes `duration_minutes` from the meeting's `duration` and writes `has_recording` as `'yes'` or `'no'`. The flattened list, `flatMeetings`, is then converted and saved:

```javascript
const parser = new Parser();
const csv = parser.parse(flatMeetings);

fs.writeFileSync(outputPath, csv);
```

The warehouse version goes the other way and widens each record. It copies the whole meeting object, then attaches `_ingested_at`, an ISO timestamp of the current time, and `_source`, set to `'zoom_api'`. A code comment says that this transformation is for BigQuery or Snowflake, though the insert call shown is the BigQuery one:

```javascript
const records = meetings.map(m => ({
  ...m,
  _ingested_at: new Date().toISOString(),
  _source: 'zoom_api'
}));

await bigquery.dataset('zoom').table('meetings').insert(records);
```